Picture a service account that was added to one team's workspace on Claude Platform. It can use that workspace, and it can also use a second one: the Default Workspace. The same holds for all other service accounts and for every user whose organization role allows API access. Files API uploads placed in the Default Workspace are therefore not kept separate from those accounts. Files that need separation belong in a workspace of their own, reached only through keys scoped to it.